Custom roles on Claude Enterprise plans need six capabilities before their users can work with the new version of projects, which is in public beta. The capabilities are Projects (beta), Chat, Code execution and file creation, Chat and Cowork unified, Claude Code, and Claude Code cloud sessions. The Projects (beta) capability alone is not enough, since the other five are also required.